# Decision Guide: Anthropic-Managed Skill, Custom Skill, or Both

Claude Skills, which are packages of instructions, code and resources for specific tasks, come in two types. The right choice depends on whether the expertise you need is about a common file format or about how your organization works.

| Your need | Skill type | Examples |
|---|---|---|
| A document in a standard format | Anthropic-managed | `xlsx`, `pptx`, `pdf`, `docx` |
| A workflow of your own | Custom | Brand guidelines, financial models |

**Choose an Anthropic-managed Skill** when a pre-built one covers the job. Anthropic maintains these, so a request for an Excel file or a PowerPoint deck can rely on `xlsx` or `pptx` without you writing a Skill.

**Choose a custom Skill** when the knowledge belongs to you. Custom Skills are user-defined and target specific workflows, which makes them the way to package organizational knowledge such as company processes and best practices.

**Use several** when the task has more than one part. Skills are composable, meaning that multiple Skills can work together in a single request to handle a complex workflow. The choice between the two types therefore applies to each piece of expertise separately, and a complex job need not be squeezed into one Skill.

One requirement holds whichever type you pick: Skills need the code execution tool enabled. In the beta API shown in the Claude Cookbook's Skills tutorial of October 14, 2025, a Python request includes it like this:

```python
tools=[{"type": "code_execution_20250825", "name": "code_execution"}]
```